**Q: Which number in a Claude Managed Agents session is the runtime cost based on?**

Read `usage.active_seconds` on the session object that Create Session (`POST /v1/sessions`, a beta endpoint called with `anthropic-beta: managed-agents-2026-04-01`) returns. It holds the cumulative time, in seconds, during which the session had at least one thread in running status, meaning the agent was actively executing. The session's runtime cost is priced on that duration.

The field is an optional number in double format. When several threads run at the same moment, the overlapping time counts once. Don't substitute `stats.duration_seconds`, which measures something else: the elapsed time since the session was created.

```json
"usage": {
  "active_seconds": 0
}
```